**Q: If the schema controls the JSON, what's left for me to write in the user message?**

The content. With structured outputs on Claude Platform, the two parts of a request have separate jobs. The schema, passed as `output_format` to `client.messages.parse` in the Anthropic Python SDK, determines the JSON format of Claude's answer. The user message describes what the response is about.

For an API response body, the message can be one sentence:

```python
messages=[
    {
        "role": "user",
        "content": "Write an API response: request req_2abc3def has an invalid email.",
    }
]
```

That sentence gives the request ID and the problem, and it lists no field names. Fields such as `status`, `data`, `errors` and `metadata` come from the Pydantic class supplied as `output_format`.